**Could someone show a full Python request where a weather tool ships with a few example arguments?**

With the Anthropic Python SDK, `input_examples` goes inside the tool's own entry in the `tools` list, beside `name`, `description` and `input_schema`:

```python
client = anthropic.Anthropic()

response = client.messages.create(
    model="claude-opus-5-6",
    max_tokens=1024,
    tools=[{
        "name": "get_weather",
        "description": "Get the current weather in a given location",
        "input_schema": {
            "type": "object",
            "properties": {
                "location": {"type": "string"},
                "unit": {"type": "string", "enum": ["celsius", "fahrenheit"]},
            },
            "required": ["location"],
        },
        "input_examples": [
            {"location": "San Francisco, CA", "unit": "fahrenheit"},
            {"location": "Tokyo, Japan", "unit": "celsius"},
            {"location": "New York, NY"},
        ],
    }],
    messages=[{"role": "user", "content": "What's the weather like in San Francisco?"}],
)
```

This call sends three examples to Claude Opus 5.6. The New York entry has no `unit`, and it is still valid because the schema's `required` list contains only `location`. The other two entries use values from the `unit` enum, since every example must be valid according to the tool's `input_schema`.